**Could I get around a review problem by switching workspaces? Our organization's default workspace is in the EU, and we have a Sign in with Claude app ready to publish.**

Switching won't help. The Claude Console sends reviews only from an organization's default workspace, and when that workspace is in the EU, the Console can't send a review at all. The restriction covers both the first submission of a Sign in with Claude app and any later change to it that needs review.

Contact [Anthropic support](https://support.claude.com/en/articles/9015913-how-to-get-support) in that situation. Sign in with Claude is in beta, so endpoints, parameters, and behavior can change.